Optional on one platform, mandatory on the other: that describes using your own bucket for readable prompt-and-response copies (Transcripts) and for the Safety Cases your team reviews. Claude Platform leaves the choice to you, whereas Claude Models on Google Cloud (Anthropic managed) insists on it. Neither platform lets you skip the bucket for Sealed Safety Data, the encrypted prompts, responses, and model reasoning. These are the customer-owned storage rules of the Enterprise Frontier Safeguards (EFS) beta.